In Amazon Bedrock model IDs, the leading prefix governs routing, and `global` is the one in `global.anthropic.claude-sonnet-5-6`, the ID for Claude Sonnet 5.6. With `global`, AWS may route requests worldwide. Confining requests to a single geography takes that geography's own prefix in its place. Claude Sonnet 5.6 might not take the prefix an application uses today, so check which prefixes the model accepts before switching to it.